After an afternoon of changing settings, a backend developer at a travel startup wants proof that the new merge gate actually stops something. Nobody has seen it hold a pull request yet.

His repository enforces a Claude Approvals starter policy, and **Claude Approvals** is now a required GitHub check. Both starter policies ask for two people on a change under `.claude/`, which makes that folder a good test. He opens a pull request that edits a file there and lets the check finish.

Two things should appear. The check's title reads **Waiting on human review from any person (1/2)**, and GitHub's merge box lists the check as required. This confirmation is the last step of the switch from observe mode to enforcement, and only after it should he change the number of approvals that GitHub requires.